**I've been handed the project to add Claude sign-up to our connector. What permissions and ownership should I chase down inside my company first?**

Line up three things for this beta feature.

First, you need the Admin role in a Claude Console organization. Second, you need a homepage, and it has to be on a domain that you can prove you control. Third, you need control over your authorization endpoint, where Claude sends its request, and over your login page.

Vendor hosting of the endpoint or login page is acceptable, but the requirement to control them still applies to you. These three sit among other prerequisites, such as a published, Verified connector listing, a permission screen and a test server.